The Zoom plugin is a partner-built Claude plugin for planning, building and debugging Zoom integrations, kept in the anthropics/knowledge-work-plugins GitHub repository. It includes a virtual-agent skill whose high-level scenarios file, `partner-built/zoom-plugin/skills/virtual-agent/scenarios/high-level-scenarios.md`, describes five Zoom Virtual Agent scenarios. In order, they are website campaign entry, a native mobile wrapper for Android and iOS, bot-to-agent escalation, URL navigation governance, and a knowledge-base sync pipeline.